Code sessions on an SSH host or in Windows Subsystem for Linux (WSL) don't move with an export and import in Claude Desktop on third-party (3P). They stay on the old device, and the user can still open them there. For an SSH session, the conversation is also saved on the host. The zip file can hold copies of their conversations, but an imported copy isn't connected to the host or to WSL.